A developer running a recipe-planning app has several agents cooperate on weekly menus. Weeks after testing, she notices that old conversations can still be read. She had assumed each one vanished when the work ended, and she wonders whether something is misconfigured.

Nothing is wrong. The app uses multiagent orchestration in Claude Managed Agents (beta), where one agent coordinates with others in a single session. Sessions are stateful resources, and their transcripts persist until the developer deletes them. To clear out the test conversations, she has to delete them herself.

Multiagent orchestration is also not eligible for Zero Data Retention (ZDR). The one exception is self-hosted Managed Agents under Legacy ZDR. Unless her deployment is self-hosted under Legacy ZDR, she should treat these sessions as outside ZDR.